The **Pause agent** button sits on the page that lists a flagged agent's risk detection findings in Claude Managed Agents. An administrator clicks it and confirms in order to stop the agent before making changes to it. Using it has a price: the sandboxes of all the agent's sessions are ended, and they stay gone after the agent is resumed.